A health informatics student has packed a lookup and a new record into one message for her class project. She cannot see how the server is supposed to know which item to fetch and which to create.

In a FHIR Bundle request, whether of type transaction or batch, every entry carries a `"request"` object with a `"method"` and a `"url"`, for example `{"method": "POST", "url": "Patient"}`. That pair states the operation and its target. In the examples of the `fhir-developer` skill in Anthropic's Claude for Healthcare plugin, POST entries also include a `"resource"`, the record being sent, while GET entries have only the `"request"`. Her two entries would take these shapes:

```json
"entry": [
  {"request": {"method": "GET", "url": "Patient/123"}},
  {
    "resource": {
      "resourceType": "Patient",
      "name": [{"family": "Smith", "given": ["John"]}]
    },
    "request": {"method": "POST", "url": "Patient"}
  }
]
```